A newsroom's archive search runs behind a Claude Enterprise MCP tunnel. After running setup with a new self-supplied certificate authority (CA), the developer suspects the stored certificate is still the old one.

Verifying the stored `tls.crt` against the new `ca.crt` settles it. Run the check from the directory holding that new file. On Helm, in each cluster:

```bash
kubectl -n mcp-tunnel get secret mcp-tunnel -o jsonpath='{.data.tls\.crt}' | base64 -d |
  openssl verify -no-CApath -no-CAstore -CAfile ca.crt
```

On Docker Compose, with the deployment directory filled in:

```bash
sudo cat /path/to/mcp-tunnel/data/tls.crt | openssl verify -no-CApath -no-CAstore -CAfile ca.crt
```

If `OK` doesn't appear, she revokes nothing, corrects any setup error, and repeats the issuing step. While repeating it, she leaves the old Secret name in her records untouched, since going back and cleanup both use it.